# Comparison: patching, security review, and PQC in Anthropic's seven projects

Patching, security review, and post-quantum cryptography (PQC) are three of the projects in "Seven security projects for defenders to start now," published by Anthropic on December 18, 2026. The author, Cybersecurity Lead Michael Moore, measures each one differently.

**Patching is measured in time.** Moore's metric is the median time from disclosure to a verified fix in production. The clock stops at verification, in line with his warning that "a closed ticket is not evidence that the vulnerability is gone."

**Security review is measured in repository coverage.** The figure to track is the share of repositories that have both a required agent review and a current threat model. An agent review is an AI agent's security review of a pull request, which Moore recommends making mandatory.

**PQC is measured in system coverage.** Here the metric is the share of systems covered by a cryptographic inventory. That matches the order of work Moore recommends: first list where cryptography is used across applications, infrastructure, and suppliers, and afterward assess the risk, prioritize, and make changes.

**The role of vendors differs.** Moore's security review advice centers on pull requests and threat models in a team's repositories. Patching and PQC both include a question for suppliers. For patching, he advises asking vendors how quickly they ship fixes and writing the answer into contracts. For PQC, he advises asking vendors for their migration timelines, since purchased products hold much of an organization's cryptography.